**`tags` in Compliance API project details**

`tags` is a map of strings in the response of the Claude Compliance API's "Get project details" endpoint, `GET /v1/compliance/apps/projects/{project_id}`. It holds the project's tags, with each tag key's text mapped to its value's text. The map is empty when tags aren't served for the project, so an empty `tags` value doesn't always mean that the project has none.

```json
{
  "tags": {
    "cost_code": "CC-100"
  }
}
```